Listing built-in tools one by one, with entries like `{"type":"bash"}`, gets a Claude Managed Agents agent-create request rejected with a 400 error about "tools". That diagnosis comes from the troubleshooting list in the launch-your-agent Claude Code skill, which says never to write such entries. Built-in tools go in through a single wrapper object, and adjustments are made with `configs` overrides where they are needed. The wrapper's type is `agent_toolset_20260401`:

```json
"tools": [{"type": "agent_toolset_20260401"}]
```